The platform team at a biotech startup maintains a small internal program that fetches a Microsoft Foundry credential for their data scientists. Lin, who looks after it, would rather reuse that program for the Claude desktop app than hand out a shared key or introduce a separate sign-in.

Claude Desktop on 3P (third-party) with Microsoft Foundry supports this through a credential helper, configured with `inferenceCredentialHelper`. A credential helper is an executable that prints the credential to stdout at runtime. It is intended for organizations that already have tooling that obtains a Microsoft Foundry credential, so Lin needs her program to be an executable that writes the credential to stdout.

Per-user identity is not guaranteed with this approach. Whether each person is identified individually depends on what the helper obtains, so Lin should check what kind of credential her program returns.